The `pptx-author` skill in Anthropic's financial-services repository is the file-producing fallback for headless runs, such as managed-agent sessions with no open Office app. It should not be used when the `mcp__office__powerpoint_*` tools are available, which is the case in Cowork plugin mode. Claude is told to use those tools instead, because they drive the user's live PowerPoint document with review checkpoints.